**Q: I always believed Claude's `messages` had to alternate strictly between user and assistant. People in my app often send two messages before a reply arrives. Must I merge those myself?**

No merging is required. The Claude API accepts consecutive messages with the same role and combines them into a single turn. This request, made with the Anthropic Python SDK and `client = anthropic.Anthropic()`, is valid:

```python
response = client.messages.create(
    model="claude-opus-5-6",
    max_tokens=1024,
    messages=[
        {"role": "user", "content": "Help me name a function."},
        {"role": "user", "content": "It parses dates."},
    ],
)
```

The two entries count as one user turn. A separate ordering rule still applies: the first message in the list must have the role `user`.